On Nadia's legal operations team, two people do heavy drafting with Claude and run out of their allowance by mid-month, while several colleagues hardly touch theirs. Money sits unused in one place as work stalls in another.

Pooled group budgets in Claude Enterprise are designed for this imbalance. A pooled group budget gives a group one shared monthly budget. Anthropic explains that this makes people who use Claude heavily less likely to hit an individual limit early in the month while others leave budget unspent. With one set up for Nadia's team, the drafters draw on the same monthly amount as their lighter-using colleagues. Member limits still apply alongside it as a guardrail against unusually high individual use.